**Tool names in Medidata's MCP Connector for Claude**

Medidata's MCP Connector for Claude has three callable tools named under the Tools heading of its Claude marketplace listing:

```
search_support_documentation
get_ranked_sites
get_supported_disease_areas
```

The same listing's description presents the connector to Medidata users as providing two tools, Platform Help for querying Medidata's platform documentation and Predictive Site Ranking for ranking clinical trial sites.